# The build-mcp-server skill and its discovery-first rule

Anthropic's claude-plugins-official GitHub repository contains a plugin called mcp-server-dev, and its entry point for Model Context Protocol (MCP) server development is the `build-mcp-server` skill, at version 0.1.0. The skill questions the developer about the use case, determines a deployment model, picks a tool-design pattern and hands off to specialized skills. The deployment models it chooses among are remote HTTP, local stdio and MCPB, a local server packaged with its runtime so users need not install Node or Python.

The skill is meant to trigger on requests such as "build an MCP server", "create an MCP", "make an MCP integration", "wrap an API for Claude", "expose tools to Claude" and "make an MCP app". A discussion of building something with the Model Context Protocol is also meant to trigger it.

Two instructions govern the start of the conversation. The first concerns context. The MCP spec is generic, while Claude has additional auth types, review criteria and limits. Before answering questions or scaffolding, Claude is therefore told to fetch the full export of the Claude connector docs:

```
https://claude.com/docs/llms-full.txt
```

The second concerns order of work. In the skill's words, the first job is "discovery, not code", on the reasoning that choosing the wrong shape early causes painful rewrites later. Scaffolding waits until the questions of Phase 1, the skill's discovery phase, have answers. Claude is to ask them conversationally and batch them into one message instead of posing them one at a time. When the developer's opening message already answers them, Claude is told to acknowledge that and skip straight to the recommendation.